Priyanka, a senior analyst at a brokerage, has been assigned a company that her firm has never written about. She needs a first draft of a report on it, and she wants the optimistic case and the pessimistic case set side by side.

In the Equity Research plugin for Claude, this task is called Initiating Coverage, one of four uses named on the plugin's marketplace listing. The example prompt for it reads:

```
Draft an initiating coverage report for Shopify with a bull/bear framework
```

The request specifies the kind of document (an initiating coverage report), the company (Shopify) and the structure (a bull/bear framework, meaning the case for the stock and the case against it). It asks for a draft. Priyanka can add Equity Research to Claude from claude.com/marketplace/plugins/equity-research and reuse the sentence with her own company's name in place of Shopify.